The `state` field of Compliance Settings in the Claude API tells you whether the Compliance API is enabled for an organization. It comes back from the beta organization endpoint `GET /v1/organizations/compliance_settings`. The field is an object, and its `type` holds one of two values, `"enabled"` or `"disabled"`. An organization with the Compliance API on reads this:

```json
"state": {
  "type": "enabled"
}
```